**Using Git for Windows' SSH client with Claude Desktop**

*Q: Can Claude Desktop's SSH sessions on Windows use the ssh.exe that ships with Git for Windows? We're on a third-party deployment.*

They can. Claude Desktop v3.6556.1 (2026-10-22) changed the `sshClientPath` key, which is in beta, so that on Windows in third-party deployments it accepts Git for Windows' `ssh.exe` or another OpenSSH 8.5 or newer located under Program Files.

Two conditions apply. First, `sshClientPath` must be set by device management, or by the bootstrap server that device management names. Second, that same device management or bootstrap server must also set `sshTransport` to `system-openssh`. If you choose an OpenSSH other than Git's, check both its version (8.5 or newer) and its location (under Program Files).